Tomás, on Anthropic's DevRel team, has written up a workflow that mentions two other companies' tools by name. He wants to make clear that naming them does not suggest any endorsement.

The claude-code-playground entry README template handles this under "Third-party notices", its last heading. It calls for one line per third-party product, service or mark named in the entry, in this form:

```markdown
[Product] is a trademark of [Owner]; use here is descriptive and implies no endorsement.
```

Tomás writes the line twice, once for each tool, replacing `[Product]` with the tool's name and `[Owner]` with the trademark's owner. Had his entry named no third-party products, services or marks, the template's instruction would be to delete the body under that heading and write "None".